Weeks ago Pavel stopped Claude Code from reading files outside the folders he was working in. Today he needs it to look at a library stored elsewhere on his disk, so he deletes that line from his preferences and saves. Claude Code's file tools still refuse.

The key he removed is `permissions.blockReadsOutsideWorkingDirectories`. Although Claude Code applies most `permissions` edits to a running session without a restart, this removal is an exception: if the key is removed mid-session, the file tools keep the block in the running session.

Lifting the block takes two steps. First, Pavel removes the key from every settings file that sets it, checking places such as `~/.claude/settings.json`, `.claude/settings.json`, and `.claude/settings.local.json`. Second, he restarts each running Claude Code session, including any left open in other terminal windows.